While adding a `set_thermostat` tool to a smart-home assistant, a developer notices that a neighboring tool definition has an extra streaming field. The new tool takes only a room name and a temperature. Does it need that field too?

It does not. The field is `eager_input_streaming`, which turns on fine-grained tool streaming in the Claude API, and it is optional. A tool that omits it gets standard buffered streaming: the API holds each parameter value, validates it, and only then streams it back. Fine-grained streaming skips those steps to speed up the first fragment of large parameters, which `set_thermostat` doesn't have.

One exception applies. If the request sends the `fine-grained-tool-streaming-2025-05-14` beta header, tools that leave the field unset stream in fine-grained mode. In that case an explicit `false` on `set_thermostat` keeps it buffered.